`tool_result` blocks, which hold the output of tools that an application ran for Claude, belong in a user message on the Claude API. That message is one part of the follow-up request in the tool loop. The request also contains the original messages and the assistant's response that asked for the tools:

```text
follow-up request:
  the original messages
  the assistant's response (with its tool_use blocks)
  a user message with the tool_result blocks
```